**Before testing an MCP server: install or update the desktop app**

Trying out a Model Context Protocol (MCP) server against Anthropic's desktop app begins with one check: the app is present on the machine and current. A developer without it gets the newest release at https://claude.ai/download, and a developer with an older installation updates it to the latest version. The app in question is Claude for Desktop, which acts as the MCP host that the server connects to.